**Q: My Claude API key lives in a secret manager. I'd rather not export it as an environment variable just to run `ant`. Can the CLI take it some other way?**

Pipe it in. The `ant` CLI for the Claude Platform has an `--api-key-stdin` flag that reads the API key from standard input, so the key goes from your secret manager to the command without being placed in the environment. Here the `op read` command fetches the key and `ant` uses it to list models:

```sh
op read op://vault/anthropic/api-key | ant --api-key-stdin models list
```

Replace the `op://` reference with the location of your own key. In this example the flag comes right after `ant`, ahead of the `models list` command. With this approach you don't set `ANTHROPIC_API_KEY`.